A security engineer kicks off her usual audit from the shell, expecting it to carry on unattended. The command returns at once with exit code 1, and no session exists. Claude Code printed:

```text
Couldn't tell whether --bg is a flag or text here, so nothing was started. To start a background session put it first: claude --bg <prompt>
```

The trouble is placement. `--bg` sat at a position where Claude Code could not decide whether she meant the background flag or ordinary text, so it started nothing. The long form behaves the same way, and the line names `--background` when that is what was typed.

To start the background session, she reruns the command in her shell with the flag first:

```bash
claude --bg --name nightly-audit "<task>"
```